A construction firm's bid-comparison tool tells its agent to title every bulk job with the project, site address, trade and date. The tool then matches titles against its own records, and the long ones never match. Each stops mid-word.

The server is shortening them. For dynamic workflows in Claude Managed Agents (beta), where an agent starts a run to handle work with many pieces, run names and phase names are cut to 64 characters, and their descriptions are cut to 256. These limits are server-set and not configurable.

The developer can have the agent's `system` prompt ask for names of 64 characters or fewer, with the distinguishing part first, and move the address and trade into the description, keeping it within 256. To tie threads to a run, the tool can use the `workflow_run_id` that each of the run's threads carries.